A circuit board inspection tool is supposed to shrink every photo before asking Claude to locate components. One upload path skipped that step, and nobody noticed for weeks because requests kept succeeding while the markers were wrong.

By default the Claude API downscales an image that exceeds the model's limits without reporting it, and the coordinates then refer to the smaller copy. To make the mistake visible, the developer adds this field to the image block:

```json
"transformations": {"oversized_image": "error"}
```

With the setting in place, an image that would have been resized gets a 400 response instead, and the response names the size that fits. He can resize the photo to those dimensions and send it again. Any request that succeeds then carried an image within the limits, whose coordinates match it directly.